**Pre-flight checklist: before asking Anthropic for more throughput on Google Cloud**

An organization on Claude Models on Google Cloud (Anthropic managed) gets one higher-limits request per 24 hours, so a few checks beforehand are worthwhile.

- [ ] **Current limits are known.** Look them up on the Claude Console's Rate limits page (`platform.claude.com/spending/rate-limits`) or fetch them with the Rate Limits API. Disregard the **Custom tier** badge as evidence of the usage tier, since all organizations on this offering display it.
- [ ] **The form is open to this organization.** HIPAA readiness, a zero data retention (ZDR) arrangement, or customer-managed encryption keys (CMEK) being turned on each rule it out. In those cases the page offers **Contact sales**, or sending the form produces an error. Go to the Anthropic account representative or https://claude.com/contact-sales. Organizations that can use the form may take those routes as well.
- [ ] **Token figures describe the busiest minute.** **Peak tokens per minute** expects peaks, and daily totals don't belong there.
- [ ] **Cache reads are subtracted from Input.** For most models, tokens read from the cache don't count toward input-token limits.
- [ ] **Per-model differences are written out.** The **Input** and **Output** values apply to each selected model. Exceptions go in the field that describes the use case.
- [ ] **No field is blank.** All are required, though the numbers can be rough estimates.

With the list complete, click **Request higher limits** on the Rate limits page, enter the values, and click **Send request**. Anthropic Support reviews the request and answers at the contact email address.